**Files API on Claude Platform on AWS: supported?**

*We access Claude through Claude Platform on AWS. File uploads: yes or no? Managed Agents too? Any model limits?*

Yes to the first two, and no model is excluded. The Files API, which stores a file so that later requests can point to it by `file_id` without sending the content again, is available on Claude Platform on AWS for every model. It works with both the Messages API and Managed Agents there, the same coverage that the Claude API has. One detail applies when you reference a file in a Messages request: the model you pick must support that file type. Images, for example, are supported on all current Claude models.